Priya, an event planner, asked Claude in a Slack thread to draft a vendor schedule. Instead of a schedule she got this: "Still waiting for available capacity — your request is queued and will start automatically. Replies in this thread are picked up automatically." She wondered whether the request had been lost.

It had not. Priya is using Claude Tag, which lets people bring Claude into Slack conversations by mentioning `@Claude`. This message means Claude Tag created a session for her request, and the session is waiting for capacity to run. It normally starts on its own within a few minutes, so she doesn't need to send the request again.

One condition changes the timing. If her organization runs Claude's sessions on its own infrastructure, the wait lasts until that infrastructure starts the session.